**Conversation: should the architecture-review bot get a stronger advisor prompt?**

Two engineers are discussing a bot whose Opus executor uses the advisor tool, the beta feature through which an executor model consults a higher-intelligence advisor model mid-generation.

**Priya:** The transcripts show it recommending queue designs without one advisor call, and several of those answers would have benefited from a second opinion.

**Tomás:** Then we're in the exception. Anthropic says Opus executors, as a family, typically call at an appropriate rate with no added prompting. Claude Haiku 4.5 is the one that reads the default guidance conservatively, which suits research and lookup but costs quality on coding.

**Priya:** Could we borrow the Haiku coding block?

**Tomás:** That one targets a Haiku executor doing predominantly coding or write tasks, and it replaces the standard timing and advice blocks. For Opus there's a short checkpoint that gets added to the system prompt. Its first paragraph reads:

```text
Call advisor for design, architecture, and risk questions where you won't touch a file. If your response would be analysis or a recommendation with no other tool calls, call advisor first. That judgment call is exactly where a second opinion is highest-value. (This does not apply to simple factual lookups or arithmetic; those you answer directly.)
```

**Priya:** That matches our failure. What else is in it?

**Tomás:** A second paragraph, the Hard rule: an advisor call must come before the first `write_file`, `edit_file`, or state-changing bash call on a task.

**Priya:** I'll add it to the other Opus bots while I'm there.

**Tomás:** Only this one. The condition is having observed Opus skip consults that would have helped, and Anthropic says not to add it as a default.